**An unanswered search call at the end of a response**

A Claude Messages API response can contain a `server_tool_use` block, Claude's call to a server tool such as web search, with no result block for it. If the server-side loop stopped at its iteration limit, that block goes back along with everything else. The next request repeats the earlier messages and the same `tools`, then ends on an `assistant` message holding the untouched `content`, with no user message after it. These steps apply, on requests that do not enable Resumable Messages (beta), to the stop reason `pause_turn`.